Double-counting is a risk when estimating what a new TRES Finance rollup rule would consolidate: groups already rolled up by an earlier rule would be counted again. The count has to omit ROLLUP and ROLLUP_FEE sub-transactions to agree with how the rollup engine itself selects. Setting `onlyRollup: false` has no effect and does not solve this. For that reason the tres-rollup-rules skill, in the TRES Finance plugin for Claude Code, instructs Claude to put `excludeRollups: true` on all of its discovery and count queries.